Each deploy of a community theater's PHP site puts three AWS values into the environment: a key ID, a secret and a session token. The volunteer webmaster wants to hand all three to Claude's client explicitly so the site can draft show blurbs.

In the Anthropic PHP SDK, the Amazon Bedrock client is `Anthropic\Bedrock\Client`, and its `withCredentials` method takes them as named arguments along with the region. The session token goes in `securityToken`.

```php
<?php

use Anthropic\Bedrock;

$client = Bedrock\Client::withCredentials(
    accessKeyId: getenv('AWS_ACCESS_KEY_ID'),
    secretAccessKey: getenv('AWS_SECRET_ACCESS_KEY'),
    region: 'us-west-2',
    securityToken: getenv('AWS_SESSION_TOKEN'),
);

$message = $client->messages->create(
    maxTokens: 256,
    messages: [
        ['role' => 'user', 'content' => 'Write a blurb for our spring comedy.']
    ],
    model: 'global.anthropic.claude-opus-4-6-v1',
);
echo $message->content[0]->text;
```

This request goes to the `bedrock-runtime` endpoint. Since Claude Opus 4.6 belongs to the models numbered 4.6 or lower, the webmaster pins the SDK to the last major version before API version `2026-10-21`. Sending that version to those models on Bedrock can return a 400 error.